AWS Marketplace is where customers manage their subscription and billing for Claude Platform on AWS, the Anthropic-operated Claude platform available through an AWS account. AWS is the invoicing party. For a team migrating from Amazon Bedrock, the invoice still comes from AWS, but the billing channel changes from a native AWS service to AWS Marketplace.